The auto-paginating iterators in the Anthropic SDKs move in one direction through Claude Managed Agents (beta) lists: forward, following `next_page`. They offer no way to step back. Returning to an earlier page is a manual job: take the `prev_page` cursor from the response and send it as the `page` parameter of a new request. Currently only `GET /v1/sessions` returns `prev_page`, so sessions are the only list where this works.

```
GET /v1/sessions?page=<prev_page value from the current response>
```